# How to give a coding agent your team's conventions in the Claude Agent SDK

These steps apply to a coding tool that resembles Claude Code and uses the `claude_code` preset, the system prompt of the Claude Code CLI.

**1. Pick the mechanism.** `append` and a custom prompt string edit the system prompt itself. An output style alters the instructions that Claude Code gives Claude for every response. CLAUDE.md, Skills, hooks and permissions all work outside the system prompt.

**2. Use `append` for product-specific rules.** Coding standards, output format and domain context can be added after the preset with `append`. The preset stays whole, so no other customization carries less risk.

**3. Use CLAUDE.md for persistent project context.** The SDK reads the file and injects its content into the conversation. Since the system prompt is left as it is, the file works with the preset, a custom string or the minimal default.

**4. Check that the file loads.** Loading depends on setting sources, and the preset plays no part in it. `'project'` covers `CLAUDE.md` or `.claude/CLAUDE.md` in the working directory, and `'user'` covers `~/.claude/CLAUDE.md`. Both are enabled under default `query()` options, so no code is required. Once you set `settingSources` (TypeScript) or `setting_sources` (Python) yourself, list every level you need. An empty `settingSources` array loads no CLAUDE.md.

This TypeScript call loads the project file and leaves out the user file:

```typescript
import { query } from "@anthropic-ai/claude-agent-sdk";

const messages = [];

for await (const message of query({
  prompt: "Add a new React component for user profiles",
  options: {
    systemPrompt: {
      type: "preset",
      preset: "claude_code"
    },
    settingSources: ["project"]
  }
})) {
  messages.push(message);
}
```